Each doubt about an eval for a Claude API application maps to a named group of checks. Doubts about whether the test cases are right fall under task design, and doubts about the scaffolding fall under harness design. Questionable cost or latency figures belong to metrics hygiene, while questionable scoring belongs to grader design. A fifth group asks whether the eval gives enough signal for the decision, that is, whether it can detect the change the developer is after. These five groups make up the eval health audit.